A bug-triage bot for a mobile fitness app works well on Anthropic-run infrastructure, except that it can't read the ticket system. The tickets sit behind a private MCP server, and the developer is about to move the bot's tools onto company machines to get closer to it.

That move wouldn't establish the connection. In Claude Managed Agents (beta), Anthropic connects to the agent's MCP servers. The worker, the program that executes bash and file tool calls in a self-hosted sandbox, doesn't make that connection. The fitting feature is an MCP tunnel, which lets the agent reach a private MCP server, such as one in front of a ticket system or company wiki. It works with a cloud environment or a self-hosted sandbox, so the bot can stay where it is.

MCP tunnels are in research preview, need an access request, and are available only on the Claude API.